# How to save every call of an MCP Inspector load test

A load test in the MCP Inspector calls a server repeatedly and ends with one latency and error-rate summary. Some questions need the raw calls instead, such as a histogram with your own buckets, a scatter of latency over time, or a join against server logs. In the Inspector CLI, add `--output <path>` to a `--load` run.

**1. Run the test with an output path.**

```bash
mcp-inspector --cli <server> --method tools/call --tool-name search \
  --tool-arg query=mcp --load --load-duration 30 --output calls.ndjson
```

The file is NDJSON: one JSON object per line, and one line per measured call. The summary is still printed to stdout. Do not add `--output-format`, which is refused with `--load`.

**2. Read the lines.**

```json
{"seq":17,"worker":3,"startMs":412.5,"latencyMs":14.218,"outcome":"ok"}
{"seq":18,"worker":0,"startMs":415.02,"latencyMs":30001.4,"outcome":"error","message":"Request timed out"}
```

`seq` numbers the call across the whole run, and `worker` identifies the worker that made it. `startMs` counts from the start of the run, or from the start of the stage in a stepped run (one that raises the load in consecutive stages). A stepped run adds a `stage` field, and a scenario run (a weighted mix of calls) adds `step`.

**3. Split by outcome.** There are three values: `ok`; `tool_error`, whose `message` is the result's text; and `error`, whose `message` is the thrown message.

**4. Mind the order and the gaps.** Lines appear in the order calls completed. Calls made during a warm-up are not written.

If the path can't be written, the CLI prints the summary first and then exits `1` with `output_write_failed`.